Working in a plain text editor over SSH, a developer on a city parking app has no IDE to suggest imports. He is writing the Java class that creates a cloud workspace for an AI agent, he knows the three class names he needs, and he has to type their packages by hand.

For a Claude Managed Agents environment, all three live in the Java SDK's beta package `com.anthropic.models.beta.environments`:

```java
import com.anthropic.models.beta.environments.BetaCloudConfigParams;
import com.anthropic.models.beta.environments.BetaLimitedNetworkParams;
import com.anthropic.models.beta.environments.EnvironmentCreateParams;
```

Each has its own role. `EnvironmentCreateParams` is the object handed to `client.beta().environments().create(...)`. `BetaCloudConfigParams` goes into its `.config(...)`. `BetaLimitedNetworkParams` goes into the config's `.networking(...)`. Two of the names begin with `Beta` and `EnvironmentCreateParams` does not, although the package is the same. The client class, `AnthropicOkHttpClient`, is imported separately from `com.anthropic.client.okhttp`.